**A store's folder vanished after my session finished. Bug?**

While the agent was working I could see `/mnt/memory/user-preferences` on my self-hosted Claude Managed Agents host. Now it's gone, and I didn't delete it.

**Answer:** That is expected. The directory is the memory store's `mount_path`, spelled `mountPath` in Java and PHP and `MountPath` in C# and Go. Your worker manages it from start to end: it creates the directory when it claims a session and removes it when it finishes with that session. The lasting copy of each memory lives in the store. Don't recreate the folder by hand, since the worker fails the work item when anything, even an empty directory, already exists at that path. Memory stores in self-hosted sandboxes are in beta on the Claude API.